Copy your path rules rather than renaming them when a proxy or firewall sits in front of a self-hosted Claude Managed Agents server that you upgrade from 0.16.0 or earlier. Renaming would remove the `/cma-onprem/` rules that the server's console and old sandboxes continue to use. Skipping the work is also risky, since requests can fail without rules for the paths that the new release calls. Those paths are `/cma-server/`.